**`total_tokens`: the default ranking metric for usage**

`total_tokens` is the metric that orders rows on `GET /v1/organizations/analytics/usage` whenever `order_by` is left out. That endpoint belongs to Claude Platform's beta Usage and Cost Analytics API and returns token counts by type. Four alternatives exist: `output_tokens`, `uncached_input_tokens`, `requests`, and `time`. The cost endpoint, `GET /v1/organizations/analytics/cost`, has a separate list consisting of `amount`, `list_amount`, and `time`, and `requests` is not on it.